`BetaManagedAgentsMemoryToolName` is the type that identifies a memory tool in the beta API for Claude Managed Agents on Amazon Bedrock. It is a string type with seven possible values:

- `memory_list`
- `memory_read`
- `memory_search`
- `memory_write`
- `memory_str_replace`
- `memory_append`
- `memory_delete`

Both the `name` field and the `type` field of a memory tool's configuration object use this type.